Two services sit on Kwame's list for the Claude Code plugin he is building at a sports data startup. One is an ordinary backend that expects a bearer token. The other pushes live updates continuously. He wonders whether one kind of connection covers both.

The quick reference of the plugin-dev plugin's mcp-integration skill (anthropics/claude-plugins-official) gives each a different Model Context Protocol (MCP) server type. The HTTP type uses REST transport and is best for API backends and token auth. The ws type uses WebSocket transport and is best for real-time and streaming work. Both authenticate with tokens.

For the backend, Kwame follows the skill's token-based example, which reads the token from an environment variable and sends it in a header:

```json
{
  "type": "http",
  "url": "https://api.example.com",
  "headers": {
    "Authorization": "Bearer ${API_TOKEN}"
  }
}
```

The skill asks that required variables such as `API_TOKEN` be documented in the README.